A holding company's reporting dashboard shows the instructions each employee saved for Claude, grouped by organization. One analyst belongs to two Claude Enterprise organizations, and the same text appears for him under both. The developer suspects his import job is copying rows between organizations.

His job is working correctly. The user preferences endpoint of the Compliance API, `GET /v1/compliance/organizations/{org_uuid}/user_preferences` (in beta, Claude Enterprise organizations only), returns two values: `conversation_preferences`, which is **Instructions for Claude** in claude.ai, and `cowork_global_instructions`, which is **Global instructions** in Cowork. Both are account-level settings. The endpoint therefore gives identical text under every Claude Enterprise organization that the member belongs to.

In practice, the dashboard should treat the text as belonging to the person. Storing it once per `user.id` removes the repeated rows without losing any per-organization variation, since there is none.